**Questions and answers: restated bids in claude-for-manufacturing**

*Where are the rules written?*
They are in `shared/contracts/supplier-bid.md`, a handoff contract at version 1 in the claude-for-manufacturing plugin of the anthropics/claude-plugins-official repository. It covers two records, the supplier bid and the selection record, and each is written whole at its own emit time.

*What marks a bid as incomplete?*
Its `conformance` field is `off_format` instead of `conforming`, and the required `fields_missing` list names every mandated field that the supplier did not supply. An empty list belongs to a conforming bid alone.

*Does `restatement_requested` mean the supplier has been contacted?*
No. It turns true once a request to restate the bid has been drafted for the buyer to send. The contract's wording is "Drafted, not sent".

*How is a restated bid told apart from the original?*
Through `bid_ref`, whose form is:

```
<event_ref>/<supplier_id>/<n>
```

Here `event_ref` is the sourcing event, such as `SRC-2026-10-14-PN-4471-B-BO`, and `n` increments each time the supplier restates. The optional `supersedes` field on the newer record holds the `bid_ref` of the one it replaces.

*What if the supplier has no vendor record?*
Normally `supplier_id` is the vendor record ID. Otherwise it is `unlisted`, accompanied by the name as the supplier wrote it.

*How long does a bid hold?*
The `validity_until` field carries the date the supplier stated. Where the supplier gave a period instead, code converts it to a date from `received_at`, the time the bid was received, and both versions are shown.

*Which other commercial terms does the record carry?*
It holds the minimum order quantity in `moq` and `moq_uom`, and the Incoterm or freight term in `freight_basis`, all as the supplier stated them.